The Enterprise Managed Auth token exchange begins with the user already signed in to Claude. Claude sends `POST /token` to the connector's authorization server, using the jwt-bearer grant and including the identity assertion, a signed JWT. After validation, the authorization server returns an `access_token`. Claude then sends tool calls to the MCP server with that `access_token` as a Bearer token, and the MCP server returns the tool results. The feature is available on Claude Team and Enterprise plans.